Financial analysts at Hana's company want to add a plugin marketplace hosted on GitHub, outside **Code**, and the download can't get through. Their devices run Claude's virtual machine for tasks or for Chat's advanced file analysis. Claude Desktop on third-party (3P) fetches such a marketplace, and each plugin that a user installs or updates from it, inside that virtual machine's sandbox, where the `allowedEgressHosts` list applies.

Hana adds the marketplace's host, such as `github.com`, to `allowedEgressHosts`, plus any other host that serves a plugin's files or npm packages, such as `registry.npmjs.org`.

Each entry opens more than the download. Claude's web fetch and shell commands can also reach a host that she adds. When many organizations share that host, as with `registry.npmjs.org`, a command can send data to an account outside her organization.